`"error"` is the default value of `prefix_mismatch_behavior` on Claude Fable 5.2. With it, a request that returns thinking blocks after `system`, `tools` or earlier messages changed receives a 400 error. That default fits production code in which such a mismatch can only mean a bug. The other value, `"drop_block"`, needs the `thinking-binding-controls-2026-08-01` beta header and carries on without the affected blocks. It is meant as a stopgap while the edit gets fixed, because dropping blocks can raise output tokens.